Asana AI uses Claude for several key features. Anthropic's customer story on Asana names five of them: Smart workflows built with AI Studio, Smart goals, Smart chat, Smart status and Smart summaries. These AI features are integrated into Asana's interface, which makes it easy for users to draw on Claude without disrupting their workflows.